**Q: My MCP proposal is basically a new feature. Can I just put "Feature" as its type in the SEP header?**

A: No, "Feature" isn't among the allowed values. SEP-1850, the Model Context Protocol process proposal created 2025-11-20, gives the `Type` field of a SEP (an MCP proposal file) exactly three options: Standards Track, Informational or Process. Pick one and write it in the header, as in this line:

```markdown
- **Type**: Standards Track
```

SEP-1850 is typed Process, since it describes the pull request workflow for authoring, reviewing and accepting proposals. Keep in mind that it has Final status and stands as a historical record of the accepted design, so changes made after finalization aren't reflected in it.